When code can't tell whether summary text in a Claude thinking block is reasoning or a progress update, the Messages API request is using `thinking.display` value `"summarized"`, which marks no difference between them. Summary text in progress update blocks with empty reasoning blocks comes from `"updates"` (beta header `thinking-display-updates-2026-08-18`). A progress update block holding a single title at most comes from `"titles"` (beta header `thinking-display-titles-2026-12-01`). Empty progress update blocks are the result of `"omitted"`.